**The session status says `running`, so the agent must still be working. Or is there a case where it isn't?**

There is such a case when async tools are enabled. In Claude Managed Agents (beta, header `managed-agents-2026-04-01`), async tools have the agent make its tool calls from short scripts that it writes. A model refusal or an error can stop the agent while those scripts remain open, and the open scripts can hold the session in `running`.

The status alone therefore doesn't show that the agent is making progress. Treat this as a failure case in your client: besides `stop_reason`, read `stop_details` on idle events, and read `session.error` events as well.